**Q: I'm new to this plugin. Once math-olympiad has a verified proof, why does it hand the proof to yet another agent?**

That is step 8, the presentation pass, which Anthropic's math-olympiad skill runs only after correctness is established. The skill's reasoning is that a verified-correct proof is often not a beautiful one, and the order of discovery is rarely the best order of presentation. A fresh presentation agent takes the verified proof and, using `references/presentation_prompts.md`, asks four questions. What is the simplest way to say this? Which lemmas should be inlined and which deserve to stand alone? Is anything overkill, such as constructing a double exponential when linear suffices? Now that the answer is known, is there a 3-line hindsight proof?